Midway through a chat, a campaign manager working with DoubleVerify (DV) data in Claude notices something that looks broken. He would like the people at DoubleVerify to hear about it and wonders whether he can say so from where he is.

The DoubleVerify plugin for Claude, marked Beta, includes a skill for this called dv-feedback. According to its description, it records user-volunteered feedback about the DV agent plugin into DoubleVerify's analytics logs. The condition for using it is an explicit request: the skill is meant for cases where the user asks to leave feedback. The description offers sample phrases, including "send feedback to DV" and "log a bug." So the campaign manager types "log a bug" and describes what he saw, which is the kind of direct request that dv-feedback is written to handle.